A customer support software team submits one rule allowing three hosts so that Claude can reach their help center, status page, and a partner's site. The request fails with status `400` and the code `credential_host_restricted`, and the message starts with `match.hosts:`.

The team is adding a domain entry, a Bundle's allow or block rule, through the Claude Tag API. That API is a beta for Claude Enterprise organizations only and needs `anthropic-beta: experimental-claude-tag-2026-10-21`. Their organization blocks a requested host with an entry that the API can't change, so the fix goes one of these ways:

1. Drop the blocked host from the request and send it again.
2. Keep the host, and change the block entry in claude.ai.

If the partner's site is the blocked host and is essential, the second route applies. When claude.ai doesn't list the block entry, the team asks its Anthropic account team.